**One added line, and the request is rejected**

A knitting-pattern converter had a working, tightly restricted sandbox setup. Its developer then added a list of Python libraries to preinstall, and the next create request came back as a 400 error.

The cause lies in how Claude Managed Agents (beta, header `managed-agents-2026-04-01`) treats a cloud environment, the configuration for an agent's sandbox. When the environment has both `packages` and `limited` networking, `allow_package_managers` must be `true` inside `networking`. The flag defaults to `false`, and the API rejects the request while it stays off, even if `allowed_hosts` lists the registry hosts.

The corrected call in the Python SDK:

```python
environment = client.beta.environments.create(
    name="pattern-converter",
    config={
        "type": "cloud",
        "packages": {"pip": ["numpy"]},
        "networking": {"type": "limited", "allow_package_managers": True},
    },
)
```